**Brek - Hotel Wholesale Booking: property, room and terms review**

Brek - Hotel Wholesale Booking is a plugin for Claude whose marketplace listing describes help for travelers beyond hotel search. According to that listing, it helps them inspect property details and compare room offers. It also helps them review three kinds of terms: breakfast, refundability and cancellation.